Avoiding payment for capability that a task doesn't need depends on testing Claude models in the right order. The lowest-cost tier goes first, so a developer scores the example inputs on Claude Haiku 4.5 and is finished if the results are good enough. Output that falls short sends the examples on to Claude Sonnet 5, and Claude Opus 5 comes in only for a task that requires it. This Haiku-upward order is how a model-selection evaluation should run.